Higgsfield's co-founder and CEO, Alex Mashrabov, described his company's handling of "model velocity" in "The Claude Code guide for startups" (Michael Segner, August 20, 2026). New video and image models arrive constantly, he said, and each one requires new skills, evaluations, routing logic and production testing before deployment. By his account, Claude Code compressed that cycle from days to hours, which let Higgsfield identify issues in production and deploy fixes in the same session. He added: "When you're competing against companies with 10x the headcount, that kind of leverage changes everything."